`sleep(1000)` is the pause before each reconnect in the Claude Managed Agents (beta) TypeScript reference custom tool loop, reached after a `finally` block closes the old stream. Any error raised while iterating an open stream leads here, since some runtimes throw their own error on a stream timeout. An error while connecting leads here only if it is an `Anthropic.APIError` with status 408, 409, 429, 5xx or no status, and it is rethrown otherwise.

```typescript
} finally {
  stream?.controller.abort();
}
await sleep(1000);
```